The capabilities page of the Claude Console, platform.claude.com/settings/capabilities, gives an administrator two controls over Claude's web search tool. One disables web search for the organization. The other restricts which domains web search covers. Web search is on for the organization unless an administrator has disabled it, so there is no organization-level opt-in step. If it has been disabled, a Messages API request that includes the tool fails with a 400 `invalid_request_error`.